**Student records and kids' data: how does use-case-triage in privacy-legal split those between FERPA and COPPA?**

The use-case-triage skill in Anthropic's claude-for-legal repository treats them as two separate federal overlays. FERPA, in the skill's description, covers education records held by a school or by a service provider acting for a school, and it brings consent requirements for disclosure along with directory-information carve-outs. COPPA covers data from children under 13 that is collected by an operator of an online service directed to children, or by an operator with actual knowledge. For COPPA the skill lists parental consent, notice, deletion rights, and strict limits on retention and sharing.